**Do I have to copy my spreadsheet into a chat window to get Claude's help with it?**

No. Claude in Excel works inside the spreadsheet itself, through a sidebar. From that sidebar it reads the data in your workbook and makes changes as you talk to it, so the conversation and the work happen in one place. You type what you want in ordinary language, such as a question about how the tabs connect, a request for a new column, or a description of a chart. Claude then answers or edits the workbook directly. An accountant validating a multi-tab revenue recognition model, for example, can ask questions, review the problems Claude finds and approve fixes, all from the sidebar.